**Dreams API: research preview status**

The Dreams API, part of the Claude API, is in research preview. Its request and response shapes are volatile, and they may change without the deprecation period that applies to stable endpoints. The API covers dreams, which are asynchronous jobs that read a memory store and past sessions and write a reorganized version of the store. The warning applies to calls such as Get a Dream (`GET /v1/dreams/{dream_id}`) and to the `BetaDream` object it returns.